A simple bullet-point summary of a document takes a single `client.messages.create` call in the Anthropic Python SDK. The prompt opens with "Summarize the following text in bullet points. Focus on the main ideas and key details:", continues with the document text, and closes with "Wrap your entire summary in <summary></summary> tags." The request names `claude-sonnet-5-5`, supplies a `system` prompt, and stops at the closing tag.

```python
response = client.messages.create(
    model="claude-sonnet-5-5",
    max_tokens=max_tokens,
    system="You are a legal analyst known for highly accurate and detailed summaries of legal documents.",
    messages=[{"role": "user", "content": prompt}],
    stop_sequences=["</summary>"],
)
```

In the Claude Cookbook guide "Summarization with Claude", this call lives in `basic_summarize(text, max_tokens=8192)`.